**Keeping the half-finished answer**

A report generator that Ravi built was refused midway through a draft. He would like the fallback model to continue from the existing text, but prefill, ending `messages` with a partial `assistant` turn, returns a 400 on models that don't support it.

The refusal's `stop_details.fallback_credit_token` in the beta Messages API helps here. This code refunds the cache-miss cost of retrying on the fallback model, and it has two retry forms. One resends the same body: `system`, `messages`, `tools` and other render-shaping fields. The other sends that body plus one appended `assistant` message holding the refusal's partial text, with trailing whitespace stripped from the final text block, and its paired server-tool blocks.

The token authorizes that appended turn as a prefill continuation even on models that otherwise disallow prefill. Ravi uses this form when `fallback_has_prefill_claim` is `true`, within the token's 5-minute lifetime.